`chatway-customer-context` is a skill in WooCommerce Customer Support by Chatway, a Claude marketplace plugin. It is used to understand a customer's history, previous issues and past interactions in Chatway before responding. The skill is meant for requests about customer history, repeat issues or account context, and for requests for a handoff brief.